**Q: Vendor DPA allows data use for "service improvement." Keep or cut?**

Cut it, according to the dpa-review skill in Anthropic's claude-for-legal privacy-legal plugin. In its protective review, used when your company is the controller, the skill reads a "service improvement" clause in a vendor's Data Processing Agreement as potential training on the controller's data. Claude is told to strike the clause and to limit the vendor's processing to providing the service to the controller. Several other clauses in that review defer to the team's playbook position, but for this one the skill states the fix directly. The proposed redline remains a draft for an attorney to review.